**What can Claude look up once Tineo is connected?**

Two kinds of lookup become available with Tineo, the travel-planning plugin in the Claude marketplace. The first is travel search: Claude can search flights, hotels, Airbnb stays, restaurants and things to do. The second looks inward, at what you already have, since Claude can find details across your trips and travel documents. You could ask for restaurants for an upcoming trip, then ask which hotel is recorded for an earlier one. A Tineo account is required, and adding a search result to your Tineo itinerary does not book it with the travel provider or charge your card.